**Commit attribution when Claude Code runs an unrecognized model**

With a third-party model behind a custom `ANTHROPIC_BASE_URL`, or any other active model that is not recognized as a Claude model, commits received a different default trailer line from August 28, 2026. Claude Code 2.1.251 made that change, and the trailer named the product itself. Its exact text was:

```
Co-Authored-By: Claude Code
```